Work with existing customers is split across three skills in Anthropic's knowledge-work-plugins sales plugin. Upcoming renewals, with their timing, risk and uplift potential, come from `renewal-radar`. Direct quotes from customers on a chosen topic, attributed and drawn from call transcripts and email, come from `customer-voice`. A health check and preparation for a quarterly business review (QBR), spanning relationship, engagement, risks and value delivered, come from `customer-health`. The plugin's README files all three under "Customers".